**Has Marc Benioff said anything about combining Claude with Salesforce?**

Yes. Marc Benioff, Chair and CEO of Salesforce, is quoted in Anthropic's Salesforce case study, originally published Oct 26 2026. He said that by fusing Claude's "extraordinary reasoning" with the trusted data, workflows, and governance every enterprise runs on, "we're delivering a dynamic interface that thinks, reasons, and acts." He added: "This is how every business will run." The description of Claude's reasoning and the prediction about how businesses will operate are Benioff's own statements, given in a study that also covers Claudeforce, the August 2026 deepening of the two companies' partnership.